`betas=["compact-2026-09-04"]` is how the Anthropic Python SDK passes the beta header for on-demand compaction, the Claude API feature that summarizes a conversation at the application's request. The header has two uses. It accompanies the request that asks for the summary, and it accompanies each subsequent request whose `messages` contain the signed `compaction` block, the object holding that summary. An ordinary chat turn sent long after the summary was made still needs it if the block is in the history.

```python
betas=["compact-2026-09-04"]
```